Developers on a payments team keep posting screenshots of failed Claude Code requests in a chat channel, and the platform lead has been tallying them by hand in a spreadsheet. Claude Code's OpenTelemetry export can do that collecting. It logs the event `claude_code.api_error`, with `event.name` set to `"api_error"`, when an API request to Claude fails.

Events travel over the logs protocol, so the lead enables a logs exporter:

```bash
export CLAUDE_CODE_ENABLE_TELEMETRY=1
export OTEL_LOGS_EXPORTER=otlp
export OTEL_EXPORTER_OTLP_PROTOCOL=grpc
export OTEL_EXPORTER_OTLP_ENDPOINT=http://localhost:4317
```

An `api_error` record carries the standard attributes along with an ISO 8601 `event.timestamp`, the per-process ordering counter `event.sequence`, the `model` (for example "claude-sonnet-5"), the message text in `error`, the request time in `duration_ms`, plus `request_id`, `speed`, `query_source` and `effort`. The `effort` value is left out when Claude Code sent no effort level. Grouping these records by `model` and `error` replaces the spreadsheet.